**I keep hearing about "Claude for Manufacturing" at work. Is it a separate AI model trained for factories, or something else?**

Something else: Anthropic describes Claude for Manufacturing as a plugin for Claude. It bundles 17 skills and four connectors, which link Claude to Autodesk Fusion, Infor, Microsoft 365 and Oracle NetSuite. Its job is drafting three kinds of documents: quotes, quality reports and supplier requests. The drafts draw on the systems your company already runs. The plugin can be installed on Team and Enterprise plans, and its skills are designed to finish with a person reviewing the work before it goes to a customer or supplier.